Users of Diego's document assistant report a strange loop. They approve permission to edit files, and afterwards the assistant can no longer open them. His client, which speaks the Model Context Protocol (MCP) over HTTP, re-authorizes with only the scope named in the latest error.

The MCP authorization specification (version 2026-07-28) addresses this in its step-up authorization flow, the process for requesting a token with more scopes. The client determines the required scopes by computing the union of its previously requested scope set and the scopes from the current challenge. Servers may emit per-operation challenges under RFC 6750 Section 3.1, and they are not required to repeat scopes granted earlier.

Suppose Diego's client first requested a read scope and now receives `scope="files:write"` in the `WWW-Authenticate` header. It re-authorizes with both the read scope and `files:write`, which preserves the permission the user had already granted.